"Why is everything divided by 14?" asks a developer on a carpooling app, who is tempted to replace the odd fractions in the login button's styles with round pixel values.

The fractions are what let the Claude button (Claude Platform OAuth, a beta that can change and might not suit production) resize as one unit. Each scalable dimension is written as `calc(Nem / 14)`, where N is its size in pixels when the text is 14 pixels:

```css
.claude-button {
  gap: calc(10em / 14);
  min-height: calc(40em / 14);
  padding: calc(8em / 14) calc(12em / 14);
  border-radius: calc(8em / 14);
}
.claude-button svg {
  width: calc(20em / 14);
  height: calc(20em / 14);
}
```

Reading the N values gives a 10-pixel gap, 40-pixel height, 8 and 12 pixels of padding, 8-pixel radius and 20-pixel logo. These lines stay untouched; changing the `font-size` line alone resizes the button.